**Our org is called "Example Organization" and I'd like that name on our Claude Code telemetry. I wrapped the whole thing in shell quotes, so the space should be fine, right?**

No. Shell quotes keep the string together, but whitespace is still outside the characters that Claude Code allows in `OTEL_RESOURCE_ATTRIBUTES`, the variable that adds custom attributes to OpenTelemetry data. Inside a value, every character outside the allowed range has to be percent-encoded, and a space becomes `%20`:

```bash
export OTEL_RESOURCE_ATTRIBUTES="org.name=Example%20Organization"
```

An equals sign inside a value needs encoding as well: write it as `%3D`. The `=` that joins the key `org.name` to its value stays as it is.